**Example of a working Claude Code plugin install link for VS Code?**

This one points to the `code-review` plugin in Anthropic's official marketplace:

```text
vscode://anthropic.claude-code/install-plugin?plugin=code-review&marketplace=anthropics/claude-plugins-official
```

To adapt it, replace two values. Set `plugin` to your plugin's name as its marketplace lists it. Set `marketplace` to the source of that marketplace, which can be a GitHub `owner/repo`, an `https://` URL, or a git SSH address.

When the recipient opens the link, the Claude Code VS Code extension shows its chat panel and the plugins dialog on that plugin's scope choice. The plugin isn't installed until the recipient picks a scope.